**Other machines in the Claude Desktop environment picker**

**Other machines** is the heading in the Claude Desktop environment picker under which pre-configured SSH connections are listed. A connection that an administrator defines with the `sshConfigs` key shows up there by its name, for example **Build server**. It becomes visible after the user quits Claude Desktop and opens it again. Versions earlier than Claude Desktop 19.28495.1 list the same connection under a heading called **SSH**.